**Q: Walk me through one run of a custom-built always-on agent, start to finish.**

Anthropic's "Building always-on agents" guide lays out the sequence for a custom build. Every run starts with an event from the event inbox, a durable list of events, whether that event is a user message, a webhook, or a timer. The worker, usually a background service, picks it up and wakes the agent in a new or existing session, the transcript of messages and tool calls. The agent reads its memory to get a baseline, takes actions within its permissions, and updates memory with anything it learned. Once the run is finished, it pushes a row to the outbox, the table of outgoing messages, and the dispatcher delivers the message to the user.